The merge step in the job-post-builder skill of Anthropic's Small Business plugin runs in four parts when a user already has a job post, interview guide or offer letter. Claude first maps the existing document's sections against the matching reference file, the skill's own guide for that phase. It then identifies what the reference has that the user's version lacks, surfaces those gaps in one question before writing, and adds the missing components only if the user confirms. The skill closes with a warning: "Never silently expand their format."